**How long is the Claude Academy human-agent teams course, and do I get anything for finishing?**

Plan on 45 minutes. "Building Effective Human Agent Teams" on Claude Academy is a short course made up of 5 lessons, and it includes 1 quiz. A completion badge comes with it as well. The course is labeled Beta, which is why its full title reads "Building Effective Human Agent Teams (Beta)". Those 45 minutes are spent on the move from single-player AI, meaning AI used as a personal assistant for tasks, to multiplayer AI, where people and agents form a team.